Budgeting space in a 200k-token context window is simple subtraction. If a request to the Claude API opens with a 50,000-token prefix, 150,000 tokens are left for the rest of the input and for Claude's output. That figure is identical whether the prefix is cached or not. Only the cost of those 50,000 tokens differs, and cost is the thing that prompt caching affects.